**Sample handoff note: closing out a move to `anthropic` Python SDK 1.x**

An engineer who upgrades someone else's project from `anthropic` 0.x to 1.x should state what was checked and what the owners must decide. A note for a project that streams from Amazon Bedrock might read as follows.

> **Environment.** With 1.x installed, I ran `python -c "import anthropic, httpx2; print(anthropic.__version__)"`. It imported both the SDK and `httpx2`, the HTTP package that 1.x depends on, and printed a 1.x version.
>
> **Matches left on purpose.** A repeat search still finds `httpx` in the invoice downloader, which never touches the SDK. It also finds a few `Raw*` names and an `output_format=Invoice` argument on `client.messages.parse`, where a helper receives a model class. None of these needs an edit.
>
> **Deleted code.** The chat worker discarded `amazon-bedrock-invocationMetrics` frames from its Bedrock stream. The SDK no longer yields them on 1.x, so I removed the filter.
>
> **Decision 1: metrics.** The dashboard job read those same frames, and it loses that data on 1.x. The SDK asks users who consume invocation metrics to open an issue.
>
> **Decision 2: region.** The API container builds `AnthropicBedrock()` without `aws_region=`, and its Dockerfile sets `AWS_REGION`, so I left it alone. The nightly script builds `AsyncAnthropicBedrock()` the same way, and I found no region for it in env files, manifests or AWS profile config. It needs `aws_region=` or `AWS_REGION`. I did not pick a value. If you confirm that it ran on the 0.x implicit default, `"us-east-1"` is the right one to write in.